**Q: Disabled versus deleted: does it matter when the Compliance API says `API key has been deactivated.`?**

It decides the fix. That 401 message covers both states. A deleted key cannot be restored, so you create a new one. A key that was only disabled can be re-enabled, and the place depends on its type:

- **Compliance Access Key** (`sk-ant-api01-...`): `claude.ai/admin-settings/api-access`, shown as **API** under **Organization settings**.
- **Console Admin API key** (`sk-ant-admin01-...`): the Admin keys page at `platform.claude.com/keys/admin-keys` in the Claude Console.

If your parent organization is enrolled in Centralized Management, a key that works across all organizations is re-enabled by a parent organization owner at `admin.claude.com/api-keys`. Resend the request once the key is active or replaced.